Complex projects such as financial models are best left until a user is comfortable with the way Claude handles files, in Anthropic's advice. Data cleaning and simple reports are the straightforward tasks that it suggests trying first. Anthropic gave this guidance on September 9, 2025 to people getting started with file creation, the Claude feature that produces spreadsheets, documents, slide decks and PDFs.